**Q: We never set `autoModeEnabled`, so our users always get a prompt before Claude writes to Microsoft 365, correct?**

That assumption doesn't hold. New Code sessions start in Auto mode by default even if you never set `autoModeEnabled`. In Auto mode, most write tools of the local Microsoft 365 connector can run without a prompt: in a task with Claude Desktop 19.39161.1 or later, and in a Code session with 20.12914.0 or later. Claude still asks before each call to `outlook_delete_event`, `outlook_respond_to_event`, `outlook_set_vacation`, and the eight send tools, unless your `toolPolicy` allows the tool. To keep the prompt for any other write tool, set it to `"ask"` in the entry's `toolPolicy`, and do it before devices update.